Skeptical colleagues keep telling a clinical quality officer that AI vendors treat safety as an afterthought, and she would like to hear from a physician who builds healthcare technology. Justin Norden, MD and co-founder of Qualified Health, speaks to this on Anthropic's healthcare solutions page, which presents Claude for healthcare organizations. His statement is short: "Safety is non-negotiable in healthcare. Anthropic has been a clear leader in building models with strong safety foundations." It carries two claims, one about the field, where safety cannot be traded away, and one about Anthropic's standing in building safe models. When she shares it with her colleagues, she should present it as Norden's assessment. The page also offers a "Read story" link beside his quote for more about Qualified Health.